**When to use Claude's citations feature**

Citations, which show where Claude found information in provided documents (for example on Google Cloud's Vertex AI), are essential in four situations:

- Users need to verify that information is accurate.
- The documents are sensitive or important.
- Transparency about where answers come from builds trust in the application.
- Users might want to read the original material.